Updating UI and session state in a React Native Zoom Video SDK app is done by reacting to event callbacks, according to the flow that the Zoom plugin's video-sdk skill recommends. The SDK event listeners are set up early in that flow, once the SDK has been initialized with `initSdk` but before the session is joined with `joinSession(joinConfig)`. The call that registers them is `addListener(EventType...)`.

```text
React Native app
  -> initSdk
  -> addListener(EventType...)
  -> joinSession(joinConfig)
```

The Zoom plugin is a partner-built Claude plugin kept in Anthropic's knowledge-work-plugins repository on GitHub.